# Training Your Own scANVI Model Versus Loading One

For label transfer, which predicts cell types in query data from an annotated reference, the scvi-tools skill of Anthropic's bio-research plugin names three routes: training a new scANVI model on the reference, loading a pre-trained model, and extending an existing model with query data through scArches, which preserves the reference. The first two are compared here.

## Training a new model

This route has up to three training runs.

| Stage | How the model is created | Training call |
|---|---|---|
| Unlabeled scVI on the reference | `scvi.model.SCVI(adata_ref, n_latent=30)` | `train(max_epochs=200)` |
| scANVI on the reference | `scvi.model.SCANVI.from_scvi_model(scvi_ref, labels_key="cell_type", unlabeled_category="Unknown")` | `train(max_epochs=50)` |
| Query model | `scvi.model.SCANVI.load_query_data(adata_query, scanvi_ref)` | `train(max_epochs=100, plan_kwargs={"weight_decay": 0.0})` |

Before the first stage, the reference is registered with `scvi.model.SCVI.setup_anndata(adata_ref, layer="counts", batch_key="batch")`. After the second, the scANVI model is written out with `.save()` so that it can be used later. The third stage is preceded by `scvi.model.SCANVI.prepare_query_anndata(adata_query, scanvi_ref)`, and its training run is a fine-tuning step that the skill calls optional but recommended.

## Loading a pre-trained model

The second route starts from a model that already exists, for example one from Model Hub. The skill says that scvi-tools keeps models on HuggingFace at huggingface.co/scvi-tools. A file is fetched with `hf_hub_download`, imported from `huggingface_hub`, and the returned path goes to `scvi.model.SCANVI.load(model_path, adata=adata_query)`. Published atlases are another place to look, since many of them supply pre-trained models that load through the same function.